**Create a Credential with curl: URL and headers**

Create a Credential, a beta Managed Agents endpoint, is called on the Claude API by POSTing to `https://api.anthropic.com/v1/vaults/$VAULT_ID/credentials`, where `$VAULT_ID` identifies the target vault. The curl call below sends four headers: the JSON content type, the API version `2026-10-21`, the beta value `managed-agents-2026-04-01`, and the API key as a bearer token.

```bash
curl https://api.anthropic.com/v1/vaults/$VAULT_ID/credentials \
    -H 'Content-Type: application/json' \
    -H 'anthropic-version: 2026-10-21' \
    -H 'anthropic-beta: managed-agents-2026-04-01' \
    -H "Authorization: Bearer $ANTHROPIC_API_KEY" \
    -d '{
          "auth": {
            "token": "bearer_exampletoken",
            "mcp_server_url": "https://example-server.modelcontextprotocol.io/sse",
            "type": "static_bearer"
          }
        }'
```